A PEM file with two certificates in it, a 10 kB certificate, and a root that is shared with other systems each miss a rule for Claude Enterprise MCP tunnels. What you provide has to be a single certificate in PEM encoding, 8 kB or smaller, and it has to be a private, self-signed root dedicated to the tunnel. These are among the CA certificate requirements, where CA stands for certificate authority.